**Q: Our team shares an account and I'm curious who made one of our agent memory stores on Bedrock. Can Terraform tell me that?**

It can, provided a creator was recorded. The Anthropic Terraform provider (public beta) has a data source, `anthropic_beta_bedrock_memory_store`, that retrieves a memory store, a named container for agent memories on Amazon Bedrock. Its read-only `created_by` attribute identifies the caller that created the store. When no creator was recorded, `created_by` is null.

Four nested attributes sit under `created_by`: `iam_user_actor`, `person_actor`, `role_actor` and `root_user_actor`. They cover an IAM user, a person at an identity provider, an IAM role and the root user.